**Glossary: storage and recovery terms for Claude Managed Agents streams (beta)**

**Buffered event.** An event such as `agent.message`, emitted after the model request that produced it completes. The buffered `agent.message` is the authoritative record of a reply.

**Preview events.** `event_start` and `event_delta`, which a stream connection receives after opting in with `event_deltas[]`. They show response text as it is generated and exist on the live stream only.

**Event history.** The list returned by `GET /v1/sessions/{session_id}/events`. Session threads have histories too. Neither kind contains preview events, and no request retrieves deltas that a client missed.

**Reconnect procedure.** The steps to take when a stream drops: reopen it, then list the event history. Buffered events emitted while the client was disconnected appear there, including the `agent.message` that an interrupted preview was building toward. The client loses the remaining deltas and keeps the response.

**Session.** A stateful resource. Its transcript persists until you delete it, even though the preview events that passed over its streams are never stored.

**Zero data retention (ZDR).** A data-handling status for which Managed Agents is not eligible, apart from self-hosted Managed Agents under Legacy ZDR. The status applies to `/v1/agents`, `/v1/sessions` and `/v1/environments`.

**HIPAA eligibility.** A second data-handling status, listed as not eligible for those three endpoints. It covers every Managed Agents sub-feature, so event deltas are not eligible either, despite being live-only events.